Before installing anything, a graduate student in history wants to know how much an assistant could actually do inside the Mac app where he stores his reading notes. He wonders whether it could only read them or could also help keep them organized.

The Drafts plugin in the Claude marketplace answers this in its description: "Manage drafts, workspaces, tags, and run actions programmatically." The plugin is a Model Context Protocol (MCP) server, which offers tools to AI assistants, and it works with the Drafts app on macOS through AppleScript.

Its scope therefore covers four things. An assistant can manage drafts, manage workspaces, manage tags, and run actions. Since the tool list includes `drafts_create_draft`, `drafts_update_draft` and `drafts_add_tags`, the student can see that the server goes beyond reading.